**Q: I post the payables transactions, and I figure that means someone else ought to reconcile that account. Does Anthropic's finance plugin agree? Also, what has to be written on the rec itself?**

It agrees. The "Segregation" best practice in the reconciliation skill of Anthropic's finance plugin says the person who reconciles an account should not be the same person who processes transactions in that account. Since you process payables, a different person should reconcile them. On your second question, the skill's "Documentation" practice says every reconciliation should include four things: the preparer, the reviewer, the date, and a clear explanation of all reconciling items, meaning the items that account for differences between the balances being compared.